**Q: Citations shows "Yes" for ZDR, so citations on Claude Opus 5.6 are zero-retention for us automatically, correct? We're on Legacy ZDR.**

Only if your organization qualifies for that model. Anthropic's feature eligibility tables rate Claude API features for Legacy ZDR (legacy zero data retention), Enterprise Frontier Safeguards ZDR (EFS ZDR, in beta) and HIPAA readiness, using three values: "Yes", "Yes (qualified)" and "No". "Yes" means the feature is fully eligible under the arrangement.

For Legacy ZDR there is a model condition. Claude Opus 5.6 is a Covered Model, one that requires 30-day retention by default, and a "Yes" applies to a Covered Model only when your organization qualifies to use that model under Legacy ZDR. Confirm the model's eligibility first, and then the feature's rating applies.